**Q: A prospect builds a chat product on top of ours and has customers of its own using Claude through it. They matched the eligibility list, so are we finished?**

There is more to do. The standard onboarding steps for Enterprise Frontier Safeguards (EFS, in beta) on Claude Models on Google Cloud (Google managed) are written for a new end customer who uses your product and your bucket. An end customer who serves Claude onward to their own customers is one of the special cases that change onboarding, and for that case your platform must follow Anthropic's customer eligibility rules. Read those rules before you work through the usual steps of creating a user profile, checking its status and sending requests.